**I assumed AI Fluency for Scientists was just lessons about prompting. Do you come away with anything you keep using?**

It goes beyond prompting advice, because you build three things during the course. In AI Fluency for Scientists (beta) on Claude Academy, the first is a workspace where Claude already knows your research, so you stop explaining it each time. The second is an agent that finds the new papers in your field and reports to you every week. The third is a five-task benchmark, a small test set of your own that shows whether a new model is better at your work. Most lessons are hands-on exercises in Claude.